Recurring strengths, growth areas and reputational traits, each backed by dated moments as evidence, form one category of data that Claude can read from a user's Find Your Great record if the user grants it; the connector labels that scope Patterns. Team goals, development plans and personal narratives form a separate category, which the Find Your Great connector names Plans & Goals.